**Anthropic's reference resize implementation for Claude**

The reference resize implementation computes the size Claude resizes an image to by applying the edge limit and the visual token limit together. With its standard-tier defaults, a 1920×1080 screenshot yields 1456×819. Scaling by hand to the longest edge gives 1568×882 and puts every coordinate noticeably off. For high-resolution-tier models, pass `max_edge=2576` and `max_tokens=4784`.

```python
import math


def count_image_tokens(width: int, height: int) -> int:
    return math.ceil(width / 28) * math.ceil(height / 28)


def resized_size(
    width: int,
    height: int,
    max_edge: int = 1568,
    max_tokens: int = 1568,
) -> tuple[int, int]:
    def fits(w: int, h: int) -> bool:
        return (
            math.ceil(w / 28) * 28 <= max_edge
            and math.ceil(h / 28) * 28 <= max_edge
            and count_image_tokens(w, h) <= max_tokens
        )

    if fits(width, height):
        return (width, height)
    if height > width:
        resized_h, resized_w = resized_size(height, width, max_edge, max_tokens)
        return (resized_w, resized_h)

    aspect_ratio = width / height
    lo, hi = 1, width  # lo always fits; hi never fits
    while lo + 1 < hi:
        mid = (lo + hi) // 2
        if fits(mid, max(round(mid / aspect_ratio), 1)):
            lo = mid
        else:
            hi = mid
    return (lo, max(round(lo / aspect_ratio), 1))
```